**Extended context missing with no error message**

*Q: I'm new to running a gateway. Developers say extended context and interleaved thinking don't work in Claude Code, but my logs show zero errors. How can that be?*

Both features fail quietly. Claude Code requests extended context and interleaved thinking purely through beta headers, and neither has a body field. If your gateway removes the header, nothing is left in the request for the upstream to reject. It never learns that the capability was requested, so the feature is simply absent. Check what your gateway does with the `anthropic-beta` header and change it to pass that header along verbatim.